Workload Authorization Grant (WAG) is an open standard for agent access, so any agent platform, MCP server or identity provider can adopt it. Each of the three has its own role. Agent platforms issue WAGs, the short-lived credentials that individual agents carry. MCP servers accept WAGs so that agents can take actions in them. Identity providers sit between agents and MCP servers.